A chief information officer is hesitant to buy a business software product that is still young, and asks how another company justified taking that step. In Anthropic's customer story about Canva, Samantha Garrett, who heads the design platform's internal AI Solutions team, explained the reasoning behind adopting Claude for Work, listed in the story under the Enterprise plan. "We felt Claude was built enterprise-first, with all the features we truly care about," she said. She acknowledged that it was very early days for Claude for Work at the time. Canva was nonetheless impressed by the product's roadmap and saw it as something that would continue to evolve in ways aligned with what Canva needed. The story calls this enterprise readiness a crucial factor in why Claude stood out at Canva.